# Anatomy of the Kubernetes Operations example skill

Anthropic's GitHub repository anthropics/claude-plugins-official contains a plugin called plugin-dev, whose plugin-structure skill teaches how Claude Code plugins are laid out. Its advanced plugin example describes a sample plugin, enterprise-devops, and one file of that sample is `skills/kubernetes-ops/SKILL.md`. The file opens with frontmatter that sets `name: Kubernetes Operations` and `version: 2.0.0`. Its description begins by naming the situations that the skill is for: "This skill should be used when deploying to Kubernetes, managing K8s resources, troubleshooting cluster issues, configuring ingress/services, scaling deployments, or working with Kubernetes manifests."

The body carries core concepts directly. On workload types, for instance, it assigns Deployments to stateless applications, citing rolling updates, rollback and replica scaling. StatefulSets go to stateful applications, which get stable network identities, persistent storage, and ordered deployment and scaling. DaemonSets cover node-level services such as log collectors, monitoring agents and network plugins.

Deeper material sits in bundled files. The skill sends readers to `references/deployment-patterns.md`, `references/troubleshooting.md` and `references/security.md`, and offers copy-paste manifests in `examples/basic-deployment.yaml`, `examples/stateful-set.yaml` and `examples/ingress-config.yaml`. A bundled script checks manifests, and its path is written with the portable reference `${CLAUDE_PLUGIN_ROOT}`:

```bash
bash ${CLAUDE_PLUGIN_ROOT}/skills/kubernetes-ops/scripts/validate-manifest.sh deployment.yaml
```

For operations on a cluster, the skill works with the sample plugin's kubernetes MCP server. Three calls are shown, which list pods, get pod logs and apply a manifest:

```javascript
const pods = await tools.k8s_list_pods({ namespace: 'default' })
const logs = await tools.k8s_get_logs({ pod: 'api-xyz', container: 'app' })
const result = await tools.k8s_apply_manifest({ file: 'deployment.yaml' })
```